**Session history stored on an organization's own infrastructure**

Hosting only the sandboxes is not the full extent of what an organization can run itself. Since November 12, 2026, it can operate the complete service on infrastructure it controls and keep session history, sessions, and agents in that place. Model requests still leave the server for a provider, which is Anthropic unless the organization chooses another. Getting started takes an access request to the Anthropic account team. The option is named self-hosted Claude Managed Agents.